When a Pro, Max, or Ultra subscriber opens Claude Code and the account they want is missing from the authentication options, updating Claude Code is the remedy. The procedure has four steps: end the current session fully with `/logout`, run `claude update`, restart the terminal completely, and run `claude` to pick the right account. The full terminal restart is needed for the update to take effect.